The smb-onboard skill in Anthropic's Small Business plugin sets a sequence for saving the business profile, the record of what Claude learned about the owner's business. Claude is told to show the draft, wait for the owner's approval, and only then write it. The skill reasons that silent writes feel intrusive and remove the owner's chance to correct misheard answers. A preview also confirms that Claude understood correctly, and it often surfaces a correction the owner would not have volunteered.